**On call tonight: how do I sort server-side fallback bug reports?**

*Claude API, beta `fallbacks` field. Triage categories?*

Server-side fallback retries safety-classifier refusals on another model, and its problems include three kinds.

First, a request didn't fall back. Check that it included `fallbacks`, that a safety classifier refused it, and that the refusal's category isn't excluded. Default routing also silently drops models that you can't access.

Second, the response came from an unexpected model. With `"default"`, the refusal's category selects the model, and Anthropic can change that routing.

Third, the `fallbacks` field returned an error. A 400 results from a list outside 1–3 entries, an entry key other than `model`, `max_tokens`, `thinking`, `output_config`, or `speed`, or `"default"` sent with `server-side-fallback-2026-06-01` instead of `server-side-fallback-2026-07-01`.